The MCP contributing guide is the reference for making direct contributions to the Model Context Protocol. It covers three targets: the specification, the SDKs, and tooling. Contributing directly is one of the ways to participate named in the MCP roadmap, alongside joining a Working Group or Interest Group, proposing or commenting on a Specification Enhancement Proposal (SEP), and starting an experimental extension.